Fast Mode on Claude Opus 5.5, a mode that prioritizes speed of output, is generally available for customers using Claude Models on Google Cloud (Anthropic managed), the offering Anthropic operates for Google Cloud customers. Anthropic's October 22, 2026 announcement gives its price as $8 per million input tokens and $40 per million output tokens.